**Q:** With Claude Science in Claude, can I actually look at a protein structure or tweak a plot, and how do I show the result to someone else?

**A:** Claude Science (beta) in Claude has redesigned viewers for figures, proteins, molecules, and genome tracks, which you open on a computer. In a figure, click the part you care about to ask Claude about it or to change it.

To send someone a link to a result, open a figure, table, or protein structure and select **Share**. If you're on Team or Enterprise, your admin may need to turn on some of these features, and some aren't available to every organization.